`~~user feedback` is a placeholder that the `/research-synthesis` skill in Anthropic's Design plugin (repository anthropics/knowledge-work-plugins) uses for a connected user feedback tool. If such a connector is connected, the skill gives Claude two instructions. The first is to pull support tickets, feature requests and NPS responses to supplement the research data. The second is to cross-reference the themes with real user complaints and requests.